**For Claude Tag domain rules, does a request get covered if it matches any one of the match conditions?**

No, it has to fit all of them. In the beta Claude API, `BetaClaudeTagBundleDomainMatch` describes the requests that a Bundle Domain covers, and those are the requests that fit every field. A Bundle Domain is a rule on a Claude Tag Bundle that allows or blocks requests, and a request that misses even one field falls outside it.

Two related objects specify the requests to cover: `BetaClaudeTagBundleDomainMatchParam` and `BetaClaudeTagBundleDomainMatchUpdate`. In the update object, any field left out stays unchanged.